To get from the command line into the Claude desktop app, Claude Code 2.1.285 provided a flag that launches the app either on the working directory or on a session. A session is chosen by adding `--continue`, or `--resume` followed by a session ID; without either, the current directory is what opens. The flag is `--desktop`:

```bash
claude --desktop --resume <id>
```